**OAuth redirect URI and scopes: Marketplace wiring for Rivet**

"Required Marketplace Wiring" in the Zoom plugin's Rivet getting-started pattern, from Anthropic's knowledge-work-plugins repository, includes two OAuth rules. The OAuth redirect URI must exactly match `installerOptions.redirectUri`, the value given to `TeamChatClient`, plus the callback path behavior. The app must also include all scopes needed by its `endpoints.*` calls, which are Rivet's typed wrappers for Zoom API requests.

```javascript
installerOptions: {
  redirectUri: process.env.RIVET_REDIRECT_URI,
  stateStore: process.env.RIVET_STATE_STORE_SECRET,
},
```